**Decision guide: how a plant system reaches Claude for Manufacturing**

Each system in a plant reaches Anthropic's Claude for Manufacturing plugin by one of a few routes. These questions sort them.

*Is it one of the four supported connectors?* Once connected, the plugin works with Microsoft 365 (documents, mail and the export landing folder), Oracle NetSuite or Infor M3 (ERP records), and Autodesk Fusion (CAD and CAM). The first three are enabled in Claude, so the plugin does not declare them; NetSuite's and M3's addresses are specific to the account. Fusion is declared in the plugin's `.mcp.json` at a local address, since its MCP server runs inside the desktop app on the user's machine.

*Is it anything else?* A maintenance system, an MES, or a different ERP or CAD system is named during setup and runs on scheduled file exports, such as a nightly CSV.

*Does the vendor publish an MCP server?* Limble does, for example. In that case the `custom-connector` skill adds it when the user chooses.

*Is a connection wanted for an unsupported system such as SAP?* `custom-connector` works down seven tiers and stops at the highest one that actually works:

1. vendor MCP
2. community MCP
3. a scoped API wrapper
4. a read-only database view
5. a Zapier bridge
6. screen automation, as a last resort
7. a scheduled export

The vendor check comes first because, the plugin's README says, most of the time a vendor already ships an MCP quietly and an admin only has to turn it on. Whatever the skill reaches is mapped onto the dataset every other skill reads, so nothing downstream changes. The README adds that credentials never touch the conversation and that the skill explains how the connection will eventually break before handing it over.